**Client and freelancer use of the Upwork plugin for Claude, compared**

The Upwork plugin for Claude serves both sides of Upwork. The table sets what the plugin's marketplace listing says each role can do beside the tools whose names mention that role's account.

| | Client | Freelancer |
|---|---|---|
| Stated uses | Search and hire talent, post jobs, manage contracts | Find work, submit proposals, track jobs |
| Dashboard tool | `upwork__get_client_dashboard` | `upwork__get_freelancer_dashboard` |
| Financial tool | `upwork__get_client_financials` | `upwork__get_freelancer_financials` |

Each role has a dashboard tool and a financial tool of its own. A third account type, the agency, also has a dashboard tool, `upwork__get_agency_dashboard`, which brings the dashboards to three against the two financial tools in the table.

Other tools in the plugin are named for actions rather than for reading information. `upwork__invite_freelancer` and `upwork__end_contract` have names close to the client tasks of hiring talent and managing contracts. `upwork__boost_profile` is named for an action on a profile. Two more begin with the verb confirm: `upwork__confirm_draft` and `upwork__confirm_attachment_upload`. The listing presents all of these by name in a single list and does not assign them to roles.

One statement in the listing applies to clients and freelancers alike. It says that Claude handles the drafting and matching, and that hiring, contracts and payments stay on Upwork.